**Q: I'm new to Claude Desktop on third-party (3P). When Claude wants to use a site in the built-in browser, I get a prompt with Allow once and Always allow. What does each one do?**

That prompt appears because, outside Auto mode and bypass permissions mode, Claude Desktop 3P asks you to approve each site before Claude acts on it. **Allow once** covers that page. **Always allow** saves the site on your device, and the approval lasts until you revoke it in **Settings**.

After you approve a site, Claude can read and interact with its pages as you see them, including pages behind your sign-in on that site. In version 19.28495.1 or later, Code sessions on the device offer **Allow for this session** in place of **Allow once** for most sites.